**Q: Whose identity does Claude Code use when I connect Claude Desktop to a remote host over SSH? Can I point it at any machine I happen to have a login for?**

It uses yours. During an SSH session, the feature in Claude Desktop's Code tab that runs Claude Code on a remote machine you manage, Claude Code signs in and runs commands on that machine as you. Anthropic draws a direct conclusion from this: SSH sessions are meant for machines you trust. Before adding an SSH connection, the test is therefore whether you manage and trust the machine, and having a login does not settle that. Anthropic points to its docs for more details.